**`customer_storage_refusal_unattributed` (Safety Cases API)**

`customer_storage_refusal_unattributed` is an error code that can appear in `error.details.error_code` when a Safety Cases API message read, a request to read a flagged message, returns 400. It means that your customer-managed key or your bucket refused the read, and Anthropic can't tell which of the two did. Check both, fix the cause, and try again. Contact your Anthropic account team if the error continues.